# The life of a room in the Zoom Rooms API

The Zoom plugin, a partner-built Claude plugin for planning, building and debugging Zoom integrations, keeps an endpoint inventory at `partner-built/zoom-plugin/skills/rest-api/references/rooms.md` in the anthropics/knowledge-work-plugins repository. The file mirrors the official Zoom API Hub OpenAPI document. Its paths are relative to the base URL `https://api.zoom.us/v2`, and each method-and-path pair has an operation ID, the name that identifies that call.

A room enters the system through the collection path. `POST /rooms` adds a Zoom Room (`addARoom`), and `GET /rooms` lists Zoom Rooms (`listZoomRooms`).

Once a room exists, `/rooms/{roomId}` addresses it with three methods. `GET` returns its profile (`getZRProfile`), `PATCH` updates that profile (`updateRoomProfile`), and `DELETE` removes the room (`deleteAZoomRoom`).

Settings have their own path, separate from the profile, and the inventory writes the placeholder there as `{id}` rather than `{roomId}`. Reading settings is `GET /rooms/{id}/settings` (`getZRSettings`), and changing them is `PATCH /rooms/{id}/settings` (`updateZRSettings`). Zoom Room controls use the same placeholder, at `PATCH /rooms/{id}/events` (`ZoomRoomsControls`).

Four more per-room paths cover the room's devices, location, sensor data and controller:

```
GET /rooms/{roomId}/devices             listZRDevices
PUT /rooms/{roomId}/location            changeZRLocation
GET /rooms/{roomId}/sensor_data         getZRSensorData
GET /rooms/{roomId}/virtual_controller  getWebzrcUrl
```

In order, these list the room's devices, change its location, get its sensor data and get the Zoom Rooms virtual controller URL. The location change is the only write among the four, and it uses `PUT` where the profile and settings updates use `PATCH`.